A data platform lead cares about one thing in Anthropic's Research Desk workshop: how the filing analysts get access to a shared body of notes that outlasts any single session. He wants to skip ahead to the completed code for that connection.

In this workshop, in anthropics/cwc-workshops, each filing analyst writes what it learned into a shared memory store that the desk keeps forever. Attaching the store is TODO 5 of the numbered `TODO(workshop-N)` stubs. The finished version is in the `research-desk/solutions` folder at `src/lib/analysis.ts`, which contains the memory-store mount on analyst sessions.

He can read that file next to the app's own `src/lib/analysis.ts` to see what the stub is missing, or copy it over the app's file. The solution copy is reference material and is excluded from the build, so the server does not run it where it sits.